Which keys can reach every workspace? A developer at a music lesson marketplace tries to answer that with curl, sending `anthropic-version: 2023-06-01` to `/v1/organizations/api_keys` and counting entries with no workspace. The count looks too high.

On API version `2023-06-01`, Claude Platform's Admin API returns `workspace_id` as `null` in two different cases: for a key in the Default Workspace and for an all-workspaces key. That field cannot separate them.

Version `2026-10-21` can. It replaces `workspace_id` with `scope`, where `scope.workspace_id` holds the real workspace ID, including the Default Workspace's, while an all-workspaces key has `scope: {"type": "organization"}` and no `workspace_id`.

```bash
curl https://api.anthropic.com/v1/organizations/api_keys \
  -H "x-api-key: $ANTHROPIC_API_KEY" \
  -H "anthropic-version: 2026-10-21"
```

Counting keys whose `scope` type is `organization` gives the true number.